**Finding whom to notify after turning off a key**

Fatima, an IT administrator at a publishing house, wants her cleanup tool to message whoever made a key once it has been switched off. For some keys the tool finds nobody, and she suspects a bug.

The Claude API's beta Disable API Key endpoint (`POST /v1/organizations/api_keys/{api_key_id}/disable`) returns a `BetaAPIKey` object whose `created_by` field identifies the actor that created the key. It holds an `id` and a `type`, which is either `"service_account"` or `"user"`:

```json
"created_by": {
  "id": "user_01WxYzAbCdEfGhJkMnPqRsTu",
  "type": "user"
}
```

The empty cases are expected. `created_by` is `null` when the creator is not recorded, which applies to legacy, workload-identity-federated or system-created keys. Fatima has the tool message the person when `type` is `"user"`, and route both `"service_account"` and `null` cases to her team's shared queue.